**Timeline of one work item in the MongoDB cookbook's Docker sandbox**

The self-hosted sandbox for the MongoDB Atlas cookbook (Claude Managed Agents, in anthropics/claude-cookbooks) handles each unit of work in this order.

**Before any work arrives.** `start.sh` has built the image and exec'd `ant beta:worker poll` on the host with `--on-work on-work.sh`.

**Claim.** The poller claims a work item and invokes `on-work.sh`, having set `ANTHROPIC_WORK_ID`, `ANTHROPIC_ENVIRONMENT_ID`, `ANTHROPIC_SESSION_ID` and `ANTHROPIC_ENVIRONMENT_KEY`.

**Launch.** The script reads those four variables, drains the work JSON from stdin, and execs a `--rm` container for the session in the foreground. The container's entrypoint is `ant beta:worker run`. If the item duplicates one for a session that is already live, the script does nothing, because it is idempotent.

**Work.** The agent works in `/workspace`, its working tree and the place where skills download. A Docker volume named `cma-ws-<session_id>` backs that directory.

**Waiting on the host.** Throughout the run, `on-work.sh` blocks. It has to, because the poller posts a stop on the work item the moment the script returns, and the CLI offers no opt-out. With a detached `docker run -d`, the stop would land before the container could claim the work, and the `bash` tool call would never run.

**Idle.** Following the SDK default, a 60-second clock starts at `session.status_idle` with `stop_reason: end_turn`. Any other event resets it. When it runs out, the container exits and `--rm` removes it.

**Next message.** The per-session volume persists, so a new container for the same session finds the tree and skills still in place. Running `docker volume rm` discards the volume.